**Will a plain `for` loop over `sessions.list()` in Python stop after the first 20 items?** *I passed `limit=20` and worry that I'm silently dropping the rest.*

It keeps going. In the Anthropic Python and TypeScript SDKs, iterating a Claude Managed Agents (beta) list result directly auto-paginates: the iterator follows the `next_page` cursor that each response returns. The `limit` parameter caps items per page, not the total.

```python
for session in client.beta.sessions.list(limit=20):
    print(session)
```

Two caveats apply. The iterator moves forward only, so going back means reading `prev_page` and passing it as `page` yourself, which currently works only for `GET /v1/sessions`. And in the other SDKs, iterating the plain list result returns a single page.